**The batch output cap in a Claude Sonnet 5.6 migration**

A batch request has to be limited to 128,000 output tokens once it targets Claude Sonnet 5.6. This step is on the migration checklist for code coming from Claude Sonnet 5.5, Claude Sonnet 5, Claude Sonnet 4.6, or Claude Haiku 5.5. Review the batches in such code and lower any output limit that is set above 128,000.